**`supports_1m: false` from a gateway (Claude Desktop on 3P)**

`supports_1m: false` is what a gateway can return in its model list to keep the smaller skill scanning size limits (100 KB and 400 KB for skills) in Claude Desktop on third-party (3P). The gateway returns it for Claude Opus 5.5, Claude Sonnet 5.5, Claude Opus 5.6, and Claude Sonnet 5.6. It is an alternative for organizations that use model discovery. The other route is to list every model that the organization offers in `inferenceModels` first, and then set `supports1m` to `false` on the entries for those four models.